**How thinking draws on `max_tokens`**

`max_tokens` covers thinking as well as visible output: the thinking that Claude Opus 5.6 does counts toward the limit even when the Claude API doesn't return it. Setting the limit too low can therefore end a long turn early. For agentic coding, use 128,000 and stream the response.

| Where | Name | Value |
| --- | --- | --- |
| API field | `max_tokens` | 128,000 |
| Java, PHP | `maxTokens` | 128,000 |
| C#, Go | `MaxTokens` | 128,000 |